Credentials, in an @Claude identity profile, are secrets that the profile injects for the session's tools. The `config-guide` skill of the `claude-tag-troubleshoot` plugin gives two examples: an API key for an MCP server, and an OAuth token created by a connection. They are scoped to the session and are not visible in chat. The profile that carries them is a named, reusable bundle of policy.